`organization_id`, `organization_uuid`, `workspace_id`, and `workspace_uuid` say where accessed content belongs on an `anthropic_access` activity, the Access Transparency event in the Compliance API Activity Feed. The organization appears as a tagged ID (`org_...`) in `organization_id` and as a UUID in `organization_uuid`. `workspace_id` is a string or null. `workspace_uuid` is a UUID, present when the access was scoped to a workspace and absent otherwise. It is not a leaf field of the transparency log (beta), the organization's append-only, signed event record, so an inclusion proof does not cover it.